**Q: I'm new to Claude API workspace rate limits. There seem to be two limits on input tokens per minute with nearly the same name. They count the same thing, don't they?**

No, they count input differently, and the difference is cache reads, meaning input tokens read from the cache. Both are values of `WorkspaceRateLimitType`, the rate limiter type in the Claude API's workspace rate limits.

The `input_tokens_per_minute` type counts every input token, and that includes cache reads. The `input_tokens_per_minute_cache_aware` type does not count cache reads. A request that reads most of its input from the cache counts in full toward an `input_tokens_per_minute` limit, while its cache reads are left out of the count under an `input_tokens_per_minute_cache_aware` limit.